An engineer who uses Claude Code through Bedrock returns to a session after a meeting and sees a catch-up on where the work stood. It had not appeared for him before, and he wants to know why it started and how to switch it off.

This is session recap, a feature added in Claude Code 2.1.108 to provide context when returning to a session. Claude Code 2.1.110 enabled it for users with telemetry disabled, a group that covers Bedrock, Vertex, Foundry and anyone using `DISABLE_TELEMETRY`. As a Bedrock user he falls in that group.

He can opt out in two ways: through `/config`, or by setting an environment variable to `0`.

```bash
CLAUDE_CODE_ENABLE_AWAY_SUMMARY=0 claude
```